**Q: YAML newbie here. Some header values in our self-hosted Claude Managed Agents config work fine without quotes. Do I really need to quote all of them?**

Quote every fixed value. `inference.headers` is a map of header name to value that the server adds to each model call, and the server refuses to start when an unquoted value is something that YAML doesn't read as text. Values such as `true` and `0042` trigger this. Entries in the map should look like the following, where the header names are your own choice:

```yaml
x-batch-enabled: "true"
x-team-code: "0042"
```

The setting has no default and no environment variable, so it lives only in the settings file. On Docker Compose, check that `docker compose ps cma-server` shows `healthy` after a restart, because the restart succeeds even when the server can't start.